**App setup for Linked billing**

An OAuth app set up for Linked billing, the beta Claude API feature that bills requests to a customer's Claude organization, has three required parts: client authentication, an operator service account, and a default workspace. The operator service account is the developer's own account, which the back end uses to send billed requests. All three must be in place before the app links and bills a customer.